Before writing code that messages an agent while a slow custom tool is still working, a developer should confirm that the SDK is at its latest version, that an agent environment exists, and that the SDK can locate a credential, for instance one from signing in with the CLI. Those three items are what it takes to start building an async tools client on Claude Managed Agents, a beta product.